**Planning a CA change for an MCP tunnel that uses your server certificate**

Revocation comes last, and preparation comes before anything else, when a Claude Enterprise MCP tunnel serves a certificate that you supplied and its certificate authority (CA) has to change. In between, you note the old CA's fingerprint, create the new CA, and have an Owner help add it to the tunnel. Next you deploy a certificate from that CA, stop serving the old certificate, and test the tunnel. Only then is the old CA revoked. This sequence is the procedure "Replace the CA of your server certificate".